The default of `display`, the field in the Messages API `thinking` parameter that controls what `thinking` blocks return, depends on the model. Claude 4.6 and earlier models default to `"summarized"`, which returns a summary of the thinking. Claude 4.7 and later models, plus Claude Mythos Preview, default to `"omitted"`, which leaves the block's `thinking` field empty. An empty field doesn't make the block disposable: pass it back to the API anyway.